**Is the Claude Tag HubSpot connector an MCP server?**

*I've set up MCP servers before, and I also have connectors on my own claude.ai account. Is the HubSpot connector in Claude Tag one of those under another name?*

It's a different thing from both. The HubSpot connector in Claude Tag makes calls to HubSpot's HTTP API, with `api.hubapi.com` preset as the allowed website. It is not an MCP server, and it is not a member's personal claude.ai connector. An admin adds it under Organization settings > Claude Tag > Claude's connectors, using a private app token from HubSpot, and pairs it with the HubSpot plugin so that Claude knows how to call that API.